A product manager has a long list of places where AI could be added to her company's software and must decide which come first. Campfire, an accounting software provider that builds on Claude, faced a similar choice, and Anthropic's case study describes how it decided.

According to the case study, traditional accounting software had reached its limits with rule-based automation, leaving accounting teams bogged down by manual tasks. Campfire prioritized its AI projects using two inputs: usage data, and the time customers spent in its software. The purpose of ranking projects this way was to maximize customer impact. The goal came with a condition attached. Campfire wanted AI to unlock new efficiency gains so that customers could achieve faster monthly closes, while maintaining accuracy and auditability in their books.